Error handling for the Claude API's browser toolset (`browser_toolset_20260801`) follows a fixed pattern when the application executes Claude's calls itself. The call that failed gets a `tool_result` with `is_error: true` and a description of what went wrong. The executor, meaning your code that performs the actions, runs nothing further from that turn. Each later call still receives its own `tool_result`, also with `is_error: true`, and with exactly this text:

```text
Not executed: an earlier action in this turn failed.
```